**`MAX_HELPERS` and call caps in the Claude Cookbook latency recipe**

`MAX_HELPERS` limits how many helper agents run concurrently in the Python recipe "Multi-agent teams under latency pressure and budgets". Set to 4, it makes each run one lead agent plus up to four helpers. It is a cost guard and plays no part in the clock mechanism. API calls are capped as well, at fifteen per helper and forty for the lead. Running the notebook top to bottom is one short team run on `claude-fable-5-1` at effort `xhigh`, which takes about a minute.

```python
MAX_HELPERS = 4
```